**Does the framework in Anthropic's change-request skill end once the change has been rolled out?**

It doesn't. The change-request skill in Anthropic's Operations plugin (repository anthropics/knowledge-work-plugins) uses a four-stage framework of assess, plan, execute and sustain, and the final stage follows execution. The third stage, Execute, means announcing the change and explaining the "why", training and supporting people, monitoring adoption, and addressing resistance. The fourth stage, Sustain, means measuring adoption and effectiveness, reinforcing new behaviors, addressing lingering issues, and documenting lessons learned. Adoption appears in both stages: it is monitored during Execute and measured during Sustain.